# Side by side: `voyage-4-lite` and `voyage-4-nano`

The suffixes "lite" and "nano" look like neighbors, but these two text embedding models from Voyage AI by MongoDB differ in how a developer obtains them and in the vectors they produce by default.

**What they share.** Both belong to Voyage AI's latest generation of text embedding models, along with `voyage-4-large`, `voyage-4`, and `voyage-code-4`. All five have a context length of 32,000 tokens. Both also support the same four embedding dimensions (the number of values in a vector): 256, 512, 1024, and 2048.

**Where they part.**

| | `voyage-4-lite` | `voyage-4-nano` |
| --- | --- | --- |
| Described as | Optimized for latency and cost | Open-weight model, Apache 2.0 license |
| Default dimension | 1024 | 2048 |

`voyage-4-nano` is a download from Hugging Face that you run yourself. The Atlas Embedding and Reranking API does not serve it. Its 2048 default is also unusual, because most Voyage AI embedding models default to 1024.

`voyage-4-lite` can be called from the `voyageai` Python package, which reads the key from the `VOYAGE_API_KEY` environment variable. A model API key from MongoDB Atlas requires version 0.3.7 or later of the package.

```python
import voyageai

vo = voyageai.Client()
texts = ["Opening hours", "Return policy"]
result = vo.embed(texts, model="voyage-4-lite", input_type="document")
print(result.embeddings[0])
```

**Picking one.** Take `voyage-4-nano` when the aim is to operate the model yourself, and `voyage-4-lite` when latency and cost lead the requirements. If retrieval quality is the priority, look further up the range: `voyage-4` balances quality with efficiency, and `voyage-4-large` gives the best general-purpose and multilingual retrieval quality.